Downstream tools receive an approved 30-day content brief in a machine-readable form: structured JSON. That JSON comes only after the business owner has signed off, and if the owner wants changes first, Claude is instructed to revise the brief until it is approved. The rule, worded "Iterate if needed; once approved, return the final brief as structured JSON (ready for downstream tools)," closes Step 6 of the content-strategy skill in Anthropic's Small Business plugin.